Sales development lead Yusuf has two former advocates who changed employers. One landed somewhere that matches his target market closely and does not yet buy from his company. The other's new employer is a maybe. He doesn't want both to get the same treatment. The watchlist skill in the partner-built Common Room plugin (anthropics/knowledge-work-plugins) separates them by fit, which it rates Strong, Possible or Poor. A champion who moved with Strong fit to a company that is not a customer is saved along with the new company and then enrolled in a champion-moved sequence through the contact-actions skill. A champion who moved with Possible fit is saved and added to a segment named "Champions — moved" for review. A segment is a group of contacts or organizations in Common Room. Yusuf approves the rows before anything is written.